**I'm writing a "reset this workspace to org defaults" routine. Can it take every limiter type from the listing and send `null` for each?**

Filter the listing first. In Claude Platform's Rate Limits API, a `value` of `null` clears a workspace override, and you can clear any settable limiter type on any `model_group`, `web_search` or `batch` group. The settable types are `requests_per_minute`, `input_tokens_per_minute`, `output_tokens_per_minute`, `input_tokens_per_minute_cache_aware`, `tokens_per_minute`, `tokens_per_day`, `tool_uses_per_second`, `fast_itpmca` and `fast_otpm`.

The list endpoints can also return types that can't be set, such as `enqueued_batch_requests`. Sending one to the Set Workspace Rate Limits endpoint returns a 400 error, and because validation covers the whole request, none of your other entries are applied. Build the reset from the settable types only. Clearing a type that has no override changes nothing. The endpoint is unavailable on Claude Platform on AWS.